After missing a tax installment, a wedding photographer asks Claude the question that worries her most: how much extra will being late cost her? She would accept even a ballpark number.

Under the tax-season-organizer skill in Anthropic's small-business plugin, Claude is told not to supply one. The skill's calculation-assumptions reference says that underpayment penalty and interest are computed per quarter on Form 2210 and depend on prior-year figures the skill does not have. Its instruction is direct: "Flag that it applies; never estimate the amount."

So the skill has Claude tell her that a penalty applies and send that question to her accountant. Claude is still directed to name the missed quarter with its amount and due date, and to show the late amount on a separate line from her next scheduled payment.